A systems administrator has been emailing team leads each month to ask which skills their people use. She would like one terminal command that returns real numbers before she asks anyone to build a pipeline.

Get Skill Usage returns per-skill usage metrics for the organization, sorted by skill name. It is available to organizations on a Claude Enterprise plan, and the API key must have the `read:analytics` scope. With such a key stored in `ANTHROPIC_API_KEY`, the call is:

```bash
curl https://api.anthropic.com/v1/organizations/analytics/skills \
    -H 'anthropic-version: 2026-10-21' \
    -H "Authorization: Bearer $ANTHROPIC_API_KEY"
```

The key travels as a bearer token in the `Authorization` header, and `anthropic-version` is set to `2026-10-21`. A successful 200 response contains a `data` array with the skill rows and a `next_page` cursor. Data is typically available with a 1-day lag.